**I'm new to this API and only got 20 plugins back, but we have way more than that. How do I ask for bigger pages?**

Twenty is the default page size of List Plugins (`GET /v1/organizations/plugins`), the Claude API endpoint for listing a Claude Enterprise organization's Plugins. The `limit` query parameter controls how many items come back per page, and it accepts values from 1 to 100:

```bash
curl "https://api.anthropic.com/v1/organizations/plugins?limit=100" \
    -H 'anthropic-version: 2026-10-21' \
    -H "Authorization: Bearer $ANTHROPIC_API_KEY"
```

Since 100 is the ceiling, a larger collection spans several pages, which you fetch by passing each response's `next_page` token as `page`.